An IT administrator at a logistics company copies a line from a tutorial that refers to "the current user" with a short word in the address. Her Zoom app is the Server-to-Server OAuth type, and she wants to know whether the shortcut applies to it.

It does not. In Zoom REST API paths, the keyword `me` can stand in for a `userId` or `accountId`, but according to the API Architecture reference in the Zoom Plugin, a partner-built Claude plugin in Anthropic's knowledge-work-plugins repository, Server-to-Server OAuth apps do not support `me` and must not use it. They must provide an actual `userId` or email address in the path:

```bash
# S2S OAuth app — MUST use actual userId or email
GET /v2/users/abc123def
GET /v2/users/john@example.com
GET /v2/users/john@example.com/meetings
```

She replaces `me` with the ID or email of the person she wants to query.